Kwame likes to deliver secrets to servers through his cloud's remote command feature, piping them into `tee`. He is about to do the same with the key for the VM that proxies his Claude Code runners' traffic.

The key for Claude Code's self-hosted Agent Proxy (public beta) must be handled differently. It belongs only in a file on the proxy's VM that only the proxy's account can read. Kwame confirms the VM and the file path, then writes the key from his own terminal, outside any Claude Code session, into a prompt that reads it without echo. He must not:

* put it on a command line or in chat
* send it with a cloud run-command service or `tee`
* type it into a `sudo` or SSH password prompt
* turn on `set -x` or other tracing in the shell or script that reads it